Anthropic's Claude Cowork product guide is written for analysts, PMs, operators, researchers, marketers, recruiters, and anyone else whose day is spent moving information between systems. It tells readers that by the end they will have three things: a working understanding of Claude Cowork, six workflows to try, and pointers for going deeper. Claude Cowork is a version of Claude that reads and writes files and uses connected work apps.